It can be tempting to manage every Secret of a Claude Enterprise MCP tunnel inside its Argo CD Application, but two must be excluded. Argo CD applies the manifests only after the setup component has run, so the setup token's Secret doesn't belong there. A prune could also remove the Secret that gives your certificate authority to the setup component, so with **Your own CA**, keep `tunnel-ca` out of the manifests as well.